**New to this: my decoded Claude Managed Agents grant has `iat`, `nbf`, `exp`, `jti`, `workspace` and `platform`. What are they, and does the customer fill them in?**

Anthropic sets all six in a workload authorization grant (beta, available by request). Here is an example excerpt:

```json
{
  "iat": 1796745600,
  "nbf": 1796745585,
  "exp": 1796745645,
  "jti": "K7QZ3M2XVBN4WJ5RT6YHCD2PLE",
  "workspace": "wrkspc_01JwQvzr7rXLA5AGx3HKfFUJ",
  "platform": "managed_agents"
}
```

`iat` is when the grant was issued, `nbf` is the not-before time, and `exp` is when it expires. `jti` is a unique ID, which your authorization server uses to refuse replays. `workspace` identifies the workspace that the agent's session runs in, and `platform` holds the value `managed_agents`.